**Checking which era an MCP Inspector connection negotiated**

After connecting, a developer may need to confirm whether the MCP Inspector ended up on legacy MCP (before the 2026-07-28 revision) or modern MCP (as of it). The question matters with the `auto` setting, which probes `server/discover` and can fall back to `initialize`. The negotiated result is displayed in two spots: as a badge on the Messages header of the **Protocol** tab, and in **Connection Info**.